**Number crunching with downloadable output**

*Analyst, not an infrastructure person. Which Claude tool can process sales figures and produce a file, with the least for me to build?*

Pick the code execution tool. It runs Python and Bash code inside a sandboxed container, and its purpose is analyzing data and generating files. In the Claude API, `code_execution` is a server tool, so Anthropic's infrastructure does the running and you write no handler code. Watch out for the similarly flavored bash tool, which is a client tool: your own application has to execute each of its calls. Server-side tools can also add usage-based charges on top of token costs.